**What's the name for the setup where one AI writes and another grades it, and is there a catch?**

That is an evaluator-optimizer workflow. As Anthropic's "Building Effective AI Agents" guide describes it, two AI systems work in iterative cycles: one generates content, the other evaluates it and provides feedback, and the cycle repeats until quality standards are met. The catch is cost. The guide says the pattern delivers significant improvements when it is properly implemented, but it comes with higher token costs. Both qualifiers matter, since the stated benefit depends on proper implementation and the extra token spending accompanies the pattern.